**Q: So I join a session with the Zoom Video SDK on Windows, then sit in a loop calling `Sleep(100)`, and nothing happens. None of my callbacks run. What did I miss?**

Your loop has no message pump, meaning nothing retrieves and dispatches Windows messages, and without one the SDK's delegate callbacks never fire. The Zoom plugin's video-sdk skill in Anthropic's knowledge-work-plugins repository lists this exact code as a common mistake and shows the fix: drain pending messages with `PeekMessage`, translate and dispatch each one, sleep briefly, and repeat until done.

```cpp
// WRONG - callbacks never fire
sdk->joinSession(context);
while (true) { Sleep(100); }

// CORRECT - process Windows messages
while (!done) {
    MSG msg;
    while (PeekMessage(&msg, NULL, 0, 0, PM_REMOVE)) {
        TranslateMessage(&msg);
        DispatchMessage(&msg);
    }
    Sleep(10);
}
```